**How far does lent access to a data source reach?**

Letting coworkers see dashboard results through your connection raises the question of what else could run on it. In Claude, the answer is bounded in two ways: only the precise queries behind that dashboard are included, and altering any of them requires approval from an editor. These two limits belong to live sharing, a beta feature of Claude Data that Team plans enable by default and Enterprise plans leave off by default. Viewers do see those queries' results regardless of their own source access, so look over the dashboard before sharing.